**Q: Which release of the Anthropic TypeScript SDK first let me work with telemetry destinations, and is there a way to test one?**

Version 0.134.0, released on 2026-10-14, added telemetry destinations to the Admin API, and it included a telemetry destination test endpoint in the same release. Upgrading to 0.134.0 or later of the Anthropic TypeScript SDK gives you both.

Two other API additions arrived in 0.134.0. Agents in Managed Agents gained `execution_identity`, and spend limit lists gained the `organization_type_not_supported` error. If your code lists spend limits, that error is a case to account for from this version on.